**Q: How can I tell that `claude mcp add` went through, and which file it touched?**

Read the command's output. When Claude Code registers a Model Context Protocol (MCP) server, it prints a confirmation. After running

```bash
claude mcp add --transport http claude-code-docs https://code.claude.com/docs/mcp
```

you'll see something like:

```text
Added HTTP MCP server claude-code-docs with URL: https://code.claude.com/docs/mcp to local config
```

A `File modified:` line follows, and it shows the configuration file that was written. The words `local config` tell you the server is registered to you in this project only. To check the connection status as well, run `claude mcp list`, where `✔ Connected` means the server is ready to use.